**I ran `claude daemon stop --any --keep-workers` on my Mac, it printed `stopped`, and agent view still says the background service did not respond. What now?**

Check your Claude Code version. If you're on macOS or Linux with a release older than v2.1.300 and the error returns after you saw `stopped`, update and then repeat both commands:

```bash
claude update
claude daemon stop --any --keep-workers
claude agents
```

The stop command ends the supervisor, the background service behind agent view (research preview), while keeping your background sessions running, and `claude agents` starts a new supervisor. Run it within about a minute of the old supervisor ending, or the sessions stop.